**Can a Claude Managed Agents session start without an agent? (Go)**

*I figured I could skip the agent step and just open a session with a model and prompt. Why is an agent involved at all?*

A session in Claude Managed Agents needs an agent that already exists, so that step cannot be skipped. The agent object is where `Model`, `System` and `Tools` are set. When you provision from code with the Anthropic Go SDK, `Beta.Agents.New()` comes first:

```go
agent, err := client.Beta.Agents.New(ctx, anthropic.BetaAgentNewParams{
    Name: "Coding Assistant",
    Model: anthropic.BetaManagedAgentsModelConfigParams{
        ID: "claude-opus-5-6",
    },
    System: anthropic.String("You are a helpful coding assistant."),
})
if err != nil {
    panic(err)
}
```

Tools are given through the `Tools` field of the same parameters. Once `agent.ID` is available, `client.Beta.Sessions.New` can reference it. A session may override these settings for itself, using the `agent_with_overrides` form of `agent`.